**My External Storage still says `pending_configuration`. I assume I have to wait until setup finishes before I can fix the typo in its name?**

There's no need to wait. The Claude API's beta Update External Storage endpoint, `POST /v1/organizations/external_storage/{external_storage_id}`, accepts External Storage in any status. A storage whose `status` is `{"type": "pending_configuration"}` can be renamed right away, or have its name cleared, exactly as one in another status can. External Storage here means the bucket in your organization's cloud account that receives inference data from Anthropic. Send the corrected text as `display_name` in the request body, or send `null` if you would rather leave it unnamed for now.